Getting a summary of a stored quarterly report from `claude-opus-5-6`, with citations switched on, takes one request and two content blocks. The file's ID goes inside `source`; the name "Q4 Report" and the citations setting go next to `source`, not within it. After the Files API upload has returned `uploaded`, the TypeScript method to call on the `Anthropic` client is `client.messages.create`:

```typescript
const response = await client.messages.create({
  model: "claude-opus-5-6",
  max_tokens: 16000,
  messages: [{
    role: "user",
    content: [
      { type: "text", text: "Summarize the key findings in this report." },
      {
        type: "document",
        source: { type: "file", file_id: uploaded.id },
        title: "Q4 Report",
        citations: { enabled: true },
      },
    ],
  }],
});
```

The report's content is billed as input tokens.